**Why does the same group show up in both the read and write lists of an artifact sharing event? I expected one or the other.**

Edit access implies view access, so every write group is also listed as a read group. On a `claude_artifact_sharing_updated` activity from the Compliance API (`GET /v1/compliance/activities`), admin-managed groups appear as `rbac_group_…` identifiers: `read_group_ids` (view) and `write_group_ids` (edit) describe access after the change, and `previous_read_group_ids` and `previous_write_group_ids` describe it before. The after-change lists reflect standing grants, which means they are populated on every sharing update for an artifact shared with groups, not only when a group grant changed. A list is empty when no group holds that access.